A tabletop role-playing game master hands players a lockpicking tool when they enter a dungeon and takes it away when they leave, all within one long chat. The developer wants to move quiet narration turns to Claude Sonnet 5 and wonders whether the trick carries over.

It doesn't. The app changes tools through `tool_addition` and `tool_removal` in appended `role: "system"` messages. Claude Sonnet 5 is not among the models listed as supporting mid-conversation system messages, so it doesn't accept those messages, and `tool_addition`, `tool_removal` and `clear_at` are unavailable on it too.

For Sonnet 5 turns on the Claude API, leave those system messages out of the request and declare whatever instructions and tools currently apply in the top-level `system` and `tools`. Keep the messages in the stored history, and send everything again to models that accept them.